Every employee at a small consultancy signs emails differently, and its slides and reports have no common top or bottom line. The operations lead wants fill-in-the-blank text to standardize them. The applying-brand-guidelines skill in Anthropic's claude-cookbooks repository has three placeholder templates in its sample `REFERENCE.md`, written for the made-up Acme Corporation, with brackets marking what to fill in. The email signature holds name, title, company and tagline, phone, email and website:

```
[Name]
[Title]
Acme Corporation | Innovation Through Excellence
[Phone] | [Email]
www.acmecorp.example
```

The slide footer carries the copyright, "Confidential" and a page number:

```
© 2025 Acme Corporation | Confidential | Page [X]
```

The report header shows the logo, document title and page count:

```
[Logo]     [Document Title]     Page [X] of [Y]
```

The operations lead would swap in the consultancy's own name, tagline and web address.